**Consent for `oauth.clientSecretHelper`**

`oauth.clientSecretHelper` is a consent-required setting in Claude Desktop on 3P (third-party). When a bootstrap server, which returns configuration to the app, delivers the value, it applies only after the user approves it. The exception is a bootstrap server whose address was set by machine-scoped device management. The `trustBootstrapDelivery` key overrides that default. A value set in an MDM profile, the local configuration file or the Enterprise Admin Console needs no approval.